Every few weeks Rafael, a research assistant who codes on a small laptop, thinks about two chores. He'd like old Claude Code conversation records cleared out without hunting for them by hand, and he'd like to decide which stream of releases his installation follows.

Both are keys in Claude Code's settings, and he sets them in his personal file, `~/.claude/settings.json`:

```json
{
  "autoUpdatesChannel": "stable",
  "cleanupPeriodDays": 20
}
```

With `autoUpdatesChannel` set to `"stable"`, Claude Code takes its updates from the stable channel. With `cleanupPeriodDays` set to `20`, it deletes session transcripts and other local session data older than 20 days. The number is a count of days and 20 is an example value, so Rafael can change it if he wants his transcripts kept for a different period. Keys he doesn't list keep their defaults.